**Q: How many chunks does Claude see per question in the Cookbook's basic RAG pipeline? I noticed `search` defaults to 5.**

It sees up to 3, because the caller overrides that default. In the basic (Level 1) pipeline of the Claude Cookbook's retrieval augmented generation (RAG) guide, published July 2, 2024, the Python function `retrieve_base` passes `k=3` to the `search` method of `db`, the guide's in-memory vector database:

```python
def retrieve_base(query, db):
    results = db.search(query, k=3)
    context = ""
    for result in results:
        chunk = result["metadata"]
        context += f"\n{chunk['text']}\n"
    return results, context
```

The loop concatenates each chunk's `text` field into one context string, with newlines around every chunk. That single string is the context passed to Claude, and the function also returns the raw results.